A platform-held bucket is the Enterprise Frontier Safeguards (EFS) choice for a platform that needs to keep its prompts from a customer. With a customer's own bucket, the customer's team can read Safety Cases and Transcripts (readable copies of prompts and responses), which show part of the platform's prompt text. The platform should therefore hold the bucket itself when its prompts need to stay away from that customer.